**Questions and answers on the components of Agentforce ADLC**

*What comes with the Agentforce ADLC plugin?*
Its listing in the Claude marketplace on claude.com shows seven skills, four agents and two hooks. ADLC stands for Agent Development Life Cycle.

*Which skills are they?*
Two have names ending in "analyze": agentforce-architecture-analyze and agentforce-d360-analyze. Two end in "generate": agentforce-generate and agentforce-persona-generate. The remaining three are agentforce-bot-upgrade, agentforce-observe and agentforce-test.

*How do the four agents divide the work?*
Writing Agentforce Agent Script (.agent) files from requirements falls to adlc-author. Scaffolding Flow/Apex metadata and deploying agent bundles is the task of adlc-engineer, the platform engineer. Testing Agentforce agents, and optimizing them on the basis of session trace analysis, is assigned to adlc-qa. The fourth, adlc-orchestrator, acts as a plan-mode orchestrator for the Agent Development Life Cycle.

*Is testing handled by an agent or by a skill?*
The plugin has one of each. The agent is adlc-qa. The skill is agentforce-test, which writes, runs and analyzes structured test suites for Agentforce agents and covers security testing alongside functional testing. Its triggers include a user writing or editing test spec YAML (AiEvaluationDefinition) and a user running `sf agent test create`.

*When do the hooks run?*
Both are tied to tool calls. The one named PreToolUse runs ahead of a tool call, while PostToolUse runs after a tool call.